What links the size of a language model's vocabulary, how well the model performs, and its handling of words outside that vocabulary? All three can be influenced by one decision about how text is divided into tokens, the smallest individual units of the model, which may be words, subwords, characters, or even bytes for Unicode. For Claude, as for other language models, that decision is the choice of tokenization method.